**Q: I see `bash_code_execution_tool_result` in a Claude API response. How is it structured?**

It is a content block in the beta Messages API response (`POST /v1/messages`) with a `tool_use_id` string and a `content` field. That field holds one of two objects: a `bash_code_execution_result` or a `bash_code_execution_tool_result_error`. The result form has `stdout` and `stderr` strings, a numeric `return_code`, and its own `content` array of `bash_code_execution_output` blocks that each carry a `file_id`. With placeholder IDs:

```json
{
  "type": "bash_code_execution_tool_result",
  "tool_use_id": "...",
  "content": {
    "type": "bash_code_execution_result",
    "stdout": "done\n",
    "stderr": "",
    "return_code": 0,
    "content": [{"type": "bash_code_execution_output", "file_id": "..."}]
  }
}
```

The error form carries an `error_code` instead.